**Choosing which tool deserves a mandatory prompt**

Amara wrote a server that connects Claude Code to her team's project workspace through the Model Context Protocol (MCP). It has tools to list projects, read notes, and add someone to a private project. Most colleagues auto-approve tool calls, so people get added without anyone having said yes. She considered splitting that one tool into a separate server.

No split is needed. Claude Code supports the `anthropic/requiresUserInteraction` annotation for tools whose permission prompt is itself the point, such as a consent or access-grant step where auto-approval would mean no human ever agreed. Amara marks only the membership tool in its `tools/list` entry:

```json
{
  "name": "add_project_member",
  "description": "Adds a person to a private project",
  "_meta": {
    "anthropic/requiresUserInteraction": true
  }
}
```

Claude Code then prompts on every call to it, while the listing and reading tools from the same server keep their normal permission behavior.